# Worked example: planning Zoom Scheduler API calls for events, teams and users

A developer wants a tool that shows scheduled events, looks up an attendee, lists teams and gets a user. The planning aid is `references/scheduler.md` in the rest-api skill of the Zoom plugin, a partner-built Claude plugin in the GitHub repository anthropics/knowledge-work-plugins. The file describes itself as the authoritative endpoint inventory for Scheduler, mirroring the official Zoom API Hub OpenAPI document, whose `paths` object its methods and paths were generated from.

The developer picks five GET operations and notes the operation ID, or operation name, of each.

| Need | Path | Operation ID |
|---|---|---|
| List events | `/scheduler/events` | `list_scheduled_events` |
| Read one event | `/scheduler/events/{eventId}` | `get_scheduled_events` |
| Read one attendee | `/scheduler/events/{eventId}/attendees/{attendeeId}` | `get_scheduled_event_attendee` |
| List team | `/scheduler/teams` | `Listteam` |
| Get a user | `/scheduler/users/{userId}` | `get_user` |

The last two rows are the only operations in their groups, the team tag and the users tag.

Next, the developer considers changing events. The scheduled events tag has two more operations, which bring it to five, and both are on `/scheduler/events/{eventId}`: PATCH is `patch_scheduled_events` and DELETE is `delete_scheduled_events`. A plan to insert an event has no match, because the plugin's inventory lists no POST operation for scheduled events.

One step remains before writing code. According to the reference, scope names are defined per operation and are frequently granular, and the exact scopes should be checked on the API Hub operation page before implementation. The developer therefore looks up each of the seven chosen operations there.